The `x-api-key` header and the `Authorization` header can each carry a bearer token (an Amazon Bedrock API key) in a direct HTTP request to Claude in Amazon Bedrock. Use either form:

```http
x-api-key: <token>
```

```http
Authorization: Bearer <token>
```

The token takes the place of signing each request. Omit the parts that belong to signing, such as the `x-amz-security-token` header and the cURL options `--aws-sigv4` and `-u`.